**Is there a way to reset a stuck Claude thread in Slack without losing the discussion?**

Yes. Send this in the stuck thread:

```
@Claude !restart
```

Claude Tag archives the stuck session and starts a fresh one that uses your organization's current configuration. The fresh session still reads the thread. This is the fix for an older thread that fails the same way on every retry while new threads work, which happens because a thread keeps the skills, plugins, and custom instructions it began with.

A second route works too. Start a new thread, restate your request, and paste a link to the old thread so Claude picks up the context.